**Q: What does JetBrains' Claude Agent actually inherit from Claude Code?**

Anthropic's case study on JetBrains names four foundational building blocks: context management, file operations, tool calls and code execution. These are the same building blocks that the case study credits with making Claude Code effective. JetBrains gets them by building Claude Agent atop Anthropic's Claude Agent SDK, the underlying technology that powers Claude Code. All four are now native within JetBrains IDEs, where Claude Agent runs in the AI Chat interface and accesses IDE functionality through the JetBrains MCP server.